To make clear when each part of a Claude Cowork plugin should be triggered, its author treats skills and agents differently. Agents, the subagents defined in `.md` files under `agents/`, get `<example>` blocks in their descriptions. Skills get the specific wording that a user would actually say, written into theirs. Both recommendations come from the "Clear trigger phrases" item in the best practices of create-cowork-plugin, Anthropic's skill for building new plugins, found in the knowledge-work-plugins repository on GitHub.